Howard and his partner have pensions, several investment accounts, staggered retirement dates and a mortgage ending partway through. Each piece affects the others, and Howard, a retired-soon machinist, wonders whether there is any setting in Claude he should change before asking it to model all of this.

There is one optional step. When a financial analysis involves complex, interdependent variables, a user working with Claude Opus 5.5 can raise the effort level, which is set in the model menu. It is not required; the required part is uploading tax returns, investment account statements, Social Security benefit estimates and a monthly expense breakdown. Howard opens the model menu, turns the effort level up, uploads his documents and describes his question. Any strategy that comes out of the analysis should be reviewed with a qualified financial professional before he acts on it.